Fast mode, selected on the Claude API with `speed: "fast"`, comes with a default fast mode rate limit on some models. Where that default exists and the organization's usage tier qualifies, there's no need to request fast mode access for the model. The default covers some models, not all of them. For Claude Opus 5, fast mode is in research preview.